**Hackathons in Anthropic's Enterprise AI Transformation Guide for Life Sciences**

Anthropic's Enterprise AI Transformation Guide for Life Sciences tells organizations not to overlook experiential learning, and it gives hackathons as the example. The guide argues that hackathons bring energy and experimentation that top-down training never achieves. Its explanation is that when teams compete to solve real problems with AI, learning happens organically and enthusiasm builds.